**Preserved-thinking check: enforcement by model**

The preserved-thinking check compares the `signature` of each replayed `thinking` block with the `system` prompt, `tools` and earlier messages sent to the Claude API. How strictly a failure is treated varies by model. Claude Fable 5.2, Claude Mythos 5.2 and the 5.6 models enforce it for every account, with no record-only mode in which a mismatch is noted but allowed. On Claude Mythos 5.1, enforcement is the default. A model without preserved thinking never runs the check.